A reference librarian often gets requests such as "find me open government data on bicycle traffic, and tell me what comes with it." She wants to know whether a plugin for Claude has tools for locating a dataset and then listing its contents. CKAN MCP Server, a Claude marketplace plugin for exploring CKAN-based open data portals such as open.canada.ca, names 20 tools in its listing. Four of them concern datasets and resources:

- `ckan_package_search`
- `ckan_find_relevant_datasets`
- `ckan_package_show`
- `ckan_list_resources`

Going by their names, the first two search for and find datasets, the third shows a package, and the fourth lists resources. These four open the list of 20. The other sixteen include tools for organizations, groups, tags, DataStore queries and portal status. The librarian can add CKAN MCP Server from claude.com/marketplace/plugins/ckan-mcp-server.